**Q: How does Claude check that charting works at all before relying on the claude-tag-data-viz graphing skill?**

The skill's verification step is a minimal smoke-test render. It puts the skill's `scripts` directory on `sys.path`, imports the `chartkit` helper library as `ck`, applies the theme, draws three sample bars in the accent color, adds the title frame and saves:

```bash
python3 -c "
import sys
sys.path.insert(0, '/path/to/graphing/scripts')
import chartkit as ck
import matplotlib.pyplot as plt
c = ck.theme()
fig, ax = plt.subplots(figsize=(8, 4))
ax.bar(['A', 'B', 'C'], [10, 30, 20], color=c.accent, width=0.5)
ck.finish(ax, title='chartkit smoke test')
print(ck.save(fig, '/tmp/ck_smoke'))
"
```

The placeholder `/path/to/graphing/scripts` must be replaced with the real absolute path. Afterward, Claude confirms that a non-empty PNG was written, then reads the image back and checks that it renders correctly.